`analyze` is a component of Verity by Codacy, a Claude marketplace plugin described as a pair programmer for coding agents. It runs an independent AI review of the current change on demand. The review serves as a second opinion on three points: the quality of the code, its security, and whether the code matches its stated intent.